A long prompt typed into Claude for Excel, PowerPoint, Word, or Outlook may reach your OpenTelemetry collector cut short, because the add-in truncates prompts at the attribute size cap (4,000 characters by default, changed with `otlp_attr_max_chars`). The prompt text is in `user.message` on the turn's root span, `agent.query`, and its original length is in `user.message_chars`. The address of the Office document that was open is in `document.url`. Both the prompt and the URL are user-generated content, and they are the only `agent.query` attributes marked that way, so account for them when scoping access controls and retention.